# Worked example: the most one Claude response can cost in output tokens

An engineer wants an upper bound on the output charge for a single synchronous Messages API call. The bound is the model's max output multiplied by its base output price per million tokens (MTok). The figures below treat 128K as 128,000 tokens and leave out input charges.

| Model | Max output | Output price | Ceiling |
| :-- | :-- | :-- | :-- |
| Claude Fable 5.2, Claude Mythos 5.2 | 128K | $40 | $5.12 |
| Claude Fable 5.1, Fable 5, Mythos 5.1, Mythos 5 | 128K | $50 | $6.40 |
| Claude Sonnet 5.6, 5.5, 5 | 128K | $10 | $1.28 |
| Claude Sonnet 4.6 | 128K | $15 | $1.92 |
| Claude Sonnet 4.5, Sonnet 4 | 64K | $15 | $0.96 |
| Claude Haiku 4.5 | 64K | $5 | $0.32 |

Claude Haiku 5.5 allows 128K output, but its price is quoted as "from $0.50", so $0.064 is the lowest that a full-length response would cost and cannot serve as a ceiling.

A low ceiling can simply reflect a shorter limit. Sonnet 4.5 and Sonnet 4 charge the same rate as Sonnet 4.6 and stop at half the length, and both are retired except on certain cloud platforms. The 64K cap comes with a 200K context window, which Haiku 4.5 and Claude Opus 4.5 share. Claude Opus 4.1 and Opus 4, likewise retired outside certain clouds, pair 200K context with just 32K output.

The 128K models all have 1M-token windows: every listed Fable and Mythos model, Opus 4.6 onward, Sonnet 4.6 onward and Haiku 5.5. The Mythos rows apply only to organizations verified through Anthropic's verification programs.